# How to connect BigQuery to Claude Tag

These steps let Claude Tag run read-only queries on chosen BigQuery datasets. The first three happen in Google Cloud and the rest in Claude Tag.

1. In the Google Cloud project that holds your BigQuery data, create a dedicated service account for the agent.
2. Create a JSON key for that service account.
3. Grant the service account two roles. Give it **BigQuery Data Viewer** (`roles/bigquery.dataViewer`) on each dataset Claude should query, and make this grant on the specific datasets rather than on the project, so Claude can read only those datasets. Give it **BigQuery Job User** (`roles/bigquery.jobUser`) on the project, so it can run query jobs.
4. Decide where the connector should apply before you save anything. The first credential you add for a service from the **Claude's connectors** tab is on in every workspace and channel as soon as it is saved, so narrower reach has to be looked into beforehand.
5. Open **Organization settings > Claude Tag > Claude's connectors**, click **Add**, and select **BigQuery**.
6. Paste the whole JSON key file from Google Cloud Console into **Claude's service account key (JSON)**, then click **Connect** to save the connector.
7. Start a new thread in a channel where the connector is on and ask:

```text
@Claude what can you access from this channel?
```

BigQuery appears in the list once the connector is live.

8. Confirm that a query runs against a dataset you granted, filling in your own names:

```text
@Claude how many rows are in <dataset>.<table>?
```